**Carrying a tool's failure flag from MCP to the Messages API**

A tool on a Model Context Protocol (MCP) server can fail and still return a result, and Claude needs to learn that it failed. The TypeScript MCP tutorial client, docs version 2026-07-28, copies the flag across with a strict comparison, so the value is `true` only when the result was marked as an error. The helper `toolResultContent` translates the MCP content blocks alongside it.

```typescript
{
  type: "tool_result",
  tool_use_id: toolUse.id,
  content: toolResultContent(result),
  is_error: result.isError === true,
}
```

MCP's `isError` thus becomes `is_error` on the Anthropic Messages API `tool_result` block.